**`SDKSessionInfo.customTitle`**

`customTitle` is a `string | undefined` field of `SDKSessionInfo`, the TypeScript Agent SDK's metadata type for a past session. It holds the session's custom title when one has been set, for example with `--name`, `/rename`, a hook's `sessionTitle` output, or the SDK's `renameSession()` function. When no custom title is set, the field holds the AI-generated session title instead, provided the session has one.

```typescript
import { listSessions } from "@anthropic-ai/claude-agent-sdk";

for (const s of await listSessions({ limit: 10 })) {
  console.log(s.customTitle ?? "(untitled)");
}
```